Describing an outcome and receiving something tangible across one's files and tools, with the AI planning and executing the steps, is what sets an agent apart from a conversational tool that answers questions in a chat window. Until recently most AI tools were of the conversational kind. Agents for coding came first, and teams outside software engineering are now building specialized agents that transform their own work. This account comes from Anthropic's guide on deploying Claude across an organization, which uses it to introduce Claude Cowork.